**Q: We've picked a change and we're about to benchmark it. Does the claude-api skill say what to record, or do we improvise?**

There is no need to improvise. The `latency-optimize` workflow has a measuring reference in `shared/latency-optimization/`, meant to be opened at exactly this point, once something is going to be timed. It covers four topics:

- what to log
- percentiles, which describe the spread of waits, such as how long the slowest 1 in 10 replies take
- comparing two versions
- the probe, the `latency_probe.py` script that times one request shape without running the app

Time the current setup beside the change, on the same tasks and from the same client, because latency varies with traffic load and time of day. A difference inside the noise is reported as "can't tell".